An on-call site reliability engineer sees the same notification from Anthropic processed twice in the logs. He thought repeats were filtered out and suspects a bug.

The Modal self-hosted sandbox demo in Anthropic's claude-quickstarts repository does filter repeats, but only on a best-effort basis. Its webhook app, `modal_sandbox_webhook.py`, deduplicates deliveries on the event ID. The record of seen IDs lives in the container's memory, and it tracks two states separately: deliveries already "handled" and deliveries still "in flight".

Because the record is in memory, it belongs to one container. Modal may serve a retry from another container, which has no knowledge of the earlier delivery. A repeated `session.status_run_started` line in the output of `modal app logs self-hosted-sandboxes` is therefore consistent with how the demo is built, and the demo's correctness does not rest on this filter.